**Worked example: four requests to the Synthflow plugin**

The marketplace listing for the Synthflow plugin, which connects Claude to the Synthflow AI voice-agent platform, gives four example prompts. Read in order, they move from building a voice assistant to checking a whole workspace.

**1. Build an assistant.** The plugin lets users create and configure voice assistants from Claude:

> Create a new inbound support assistant with a friendly tone that greets callers and routes billing questions to a human.

**2. Learn why people call.** Managing calls is also among the listed capabilities, and this prompt asks for call records and a summary:

> Pull the transcript and outcome of my last 10 calls and summarize the most common reasons people called.

**3. Look for failures.** A larger sample from one named agent is the subject here:

> Review the last 100 calls for my Appointment Booking agent and flag anything that went wrong.

Reviewing calls is the task of the plugin's call-review skill, which audits an agent's recent calls for four kinds of trouble: unresolved outcomes, repetition, dropout and compliance risks.

**4. Check the workspace.** The last prompt concerns phone numbers, another resource that the plugin manages:

> Audit my workspace: which assistants have no phone number assigned, and which numbers are unused?

These four requests do not cover everything in the listing. It also says that users can manage knowledge bases and actions and run agent simulations from Claude, and none of the example prompts mentions those three.